**The life of one screenshot in Claude's computer use tool**

Follow a single image through an agent that uses `computer_toolset_20260801` on the Claude API, running on a macOS Retina display with a logical size of 1440x900.

**Capture.** Claude calls `screenshot`. Retina displays capture at a device pixel ratio of 2, so the raw image is 2880x1800.

**Resize.** A Retina mismatch can be fixed by downscaling the image 2x or by halving the coordinates Claude returns. Here the raw long edge is over the 2,576 pixels that toolset models accept, so the application downscales to 1440x900. Resizing now, before the image is first sent, also prepares it for later: once a request holds more than 20 images, each one faces a stricter width and height limit. Anything 1920x1080 or smaller satisfies it.

**Return.** The image goes back as base64 PNG (JPEG also works). A large capture could be compressed for better performance, and metadata such as a timestamp or display state is useful to include.

**Click.** Claude answers in the pixel space of the full-display screenshot it saw. This image matches the logical screen, so the coordinates apply directly. For a screen larger than the model's limit, Python code reuses one factor for both steps, and nothing further is required:

```python
scaled_width = int(screen_width * scale)
scaled_height = int(screen_height * scale)
screenshot = capture_and_resize(scaled_width, scaled_height)

def execute_click(x, y):
    perform_click(x / scale, y / scale)
```

`capture_and_resize` and `perform_click` are the application's own functions.

**History.** The image then stays in the conversation and counts toward the 20. An agent that prunes old screenshots and sends images above the stricter limit has to prune often enough to hold 20 or fewer.